**Questions and answers for teams integrating with Claude through MCP**

These answers give Anthropic's positions from its April 22, 2026 post "Building agents that reach production systems with MCP." MCP, the Model Context Protocol, is a common layer between agents (clients) and servers that expose a system's capabilities.

**Does an MCP server replace our API or our command-line tool?**
No. Anthropic expects a mature integration to ship all three. The API is the foundation, the CLI serves local-first environments, and MCP serves cloud-based agents.

**When is an MCP server the thing to build?**
Anthropic recommends building one, and designing it well, when the goal is for production agents in the cloud to reach your system.

**Does anyone else gain from our server?**
According to Anthropic, every integration built on MCP strengthens the ecosystem, which means fewer edge cases solved alone and fewer bespoke integrations to maintain.

**Why add skills to a working server?**
Skills teach an agent how to use tools to do real work. Anthropic says, for Claude in general and not for a named model version, that the combination lets it act more like a domain specialist. MCP provides the tools, and skills let Claude orchestrate a workflow end to end.

**How do skills and servers get delivered together?**
There are two general patterns. One bundles skills and MCP servers as a plugin. The other distributes skills from, or alongside, an MCP server.

**We are building a client that connects to many servers. How do we limit context use?**
Two patterns apply. Tool search loads tool definitions on demand, and programmatic tool calling processes tool results in code. Anthropic says they compose naturally across multiple servers, producing leaner context, fewer round-trips and faster responses.